# Runbook: monitoring Claude prompt caching across languages and platforms

A team runs Claude services in several SDK languages and on more than one cloud. All use prompt caching, which reuses a prompt prefix across requests. This runbook keeps the shared dashboard accurate.

**Normalize the field names.** The response's `usage` object reports tokens written to the cache and tokens read from it. Spelling varies by language:

| Where | Cache writes | Cache reads |
| --- | --- | --- |
| API response | `cache_creation_input_tokens` | `cache_read_input_tokens` |
| C#, Go | `CacheCreationInputTokens` | `CacheReadInputTokens` |
| Java, PHP | `cacheCreationInputTokens` | `cacheReadInputTokens` |

Flag requests where both values are 0, since those prompts were not cached.

**Share one minimum-length table among four platforms.** Each model has a minimum cacheable prompt length, for example 512 tokens for Claude Opus 5.6. The same per-model minimums apply on the Claude API, Claude in Microsoft Foundry, Claude Platform on AWS and Claude Models on Google Cloud (Google managed), wherever the model is available.

**Configure Amazon Bedrock separately.** AWS operates Amazon Bedrock (`bedrock-mantle`). Take its usage field names, minimums and failure behavior from the Bedrock prompt caching documentation at https://docs.aws.amazon.com/bedrock/latest/userguide/prompt-caching.html. Claude Platform on AWS belongs with the four platforms above and should not be grouped with Bedrock.

**Record model status per platform.** Claude Opus 4.1 is retired on the Claude API and the other Anthropic-operated platforms, and Claude Opus 4.5 is deprecated on them. Claude Models on Google Cloud (Google managed) shares the caching minimums but sets its own retirement schedule. Amazon Bedrock sets its own schedule too.